**The `_MODEL_NAME` variables for pinned models in Claude Code**

`ANTHROPIC_DEFAULT_OPUS_MODEL_NAME`, `ANTHROPIC_DEFAULT_SONNET_MODEL_NAME` and `ANTHROPIC_DEFAULT_HAIKU_MODEL_NAME` set the display name of a pinned model in Claude Code's `/model` picker. A pinned model is the ID assigned to an alias, for example through `ANTHROPIC_DEFAULT_OPUS_MODEL` for `opus`. If the name variable is not set, the row shows the model's name when Claude Code recognizes the pinned ID, and it shows the pinned ID itself otherwise. The ID below is a placeholder.

```bash
export ANTHROPIC_DEFAULT_OPUS_MODEL="your-opus-model-id"
export ANTHROPIC_DEFAULT_OPUS_MODEL_NAME="Team Opus"
claude
```